**Mapping job states from a translation queue**

Kwame's localization service translates whole product catalogs in a queue that reports five internal states: queued, working, reviewing, done and crashed. He needs to express them in what he returns to Claude after a tool call.

On the Claude API, a `tool_result` block has a `status` field with three values. `running` means the call is still going and accepts more results, which covers queued, working and reviewing. `completed` means the call has ended; a block with neither `status` nor `is_error` says the same. `failed` means it ended with an error, equivalent to `is_error: true`.

```json
{
  "type": "tool_result",
  "tool_use_id": "toolu_01",
  "content": "Job 8 is queued. The catalog is still being translated.",
  "status": "running"
}
```

A `running` first result makes the call async. That works only for custom tools, on a model that supports async tools, with the wait tool (`wait_20261101`) in `tools`. One block never carries both `status` and `is_error`.